**Our on-call runbook says "any 403 on a customer's bill: send them the link flow again." Is that right for `user_profile_not_billable`?**

Rewrite that step. Linked billing, a beta part of Claude Platform OAuth, lets your OAuth app charge Claude API requests to a customer's Claude organization. Its 403 `user_profile_not_billable` error has four causes, and linking the same organization again can fix only the second. Have the runbook check them in this order:

1. The credential on the request.
2. Whether your app has operator-only authentication turned off, so that only the customer's own access token can bill them.
3. The customer's organization, which may be ineligible or have no billing set up.
4. Something visible only to Anthropic.

Identify the cause first, and only then decide whether the customer needs to relink.